Blocking `command` plugin sources in Claude Code has been possible since v2.1.229, and from v2.1.238 the same switch also stops marketplace `headersHelper` commands. A marketplace declared in the organization's managed settings keeps its `headersHelper` command. If the administrator leaves the switch unset, it takes its behavior from `allowManagedHooksOnly`. The switch is `disableCommandPluginSources`, set to `true` in a managed source; user and project settings files can't apply it.